A business school student is assembling a presentation on small companies that apply AI to hiring, and she wants one example that serves both employers and applicants. Braintrust fits that brief. According to Anthropic's customer case study, Braintrust is an AI-powered recruiting platform, a small company located in North America, and it builds on the Claude Platform. It uses Claude for two purposes: speeding up the hiring process for its clients, who are the employers, and helping job seekers advance their careers. On the employer side, Claude powers initial screening interviews and a job description generator. On the job seeker side, the platform offers personalized job recommendations and insights into a candidate's standing. The student can therefore present Braintrust as a recruiting company that addresses pain points on both sides.